**Python SDK: find the federation rules for one issuer, then retire one. Which calls?**

Use `list()` and `archive()` on `client.organization.federation.rules`. These manage Workload Identity Federation rules, the `fdrl_...` resources that bind an issuer to a service account, through Anthropic's Admin API with an `org:admin` OAuth token.

```python
client = anthropic.Anthropic()

rules = client.organization.federation.rules.list(
    issuer_id="fdis_01ABCDEFabcdef0123456789XY"
)
for rule in rules:
    print(f"{rule.id}: {rule.name}")

rule = client.organization.federation.rules.archive("fdrl_01ABCDEFabcdef0123456789XY")
print(f"id: {rule.id}")
print(f"archived_at: {rule.archived_at}")
```

The `issuer_id` filter is optional, so leave it out when you don't want to narrow the list to one issuer. The `archive` call takes the rule ID as its argument and returns the rule, from which you can read `id` and `archived_at`.